For easy remembering, a comic-book store's recommendation bot uses a short vanity address that forwards to the monitoring vendor's real one. The developer entered the short address for trace export, and the Claude Console now reports "Redirect (status 3xx)".

OpenTelemetry delivery from the Claude API doesn't follow redirects, so the destination, the setting that holds the OTLP endpoint and credentials, needs the URL that the short address redirects to. A `3xx` response also makes the API disable the destination, and spans dropped while it is disabled aren't sent later. An admin opens the destination on the OpenTelemetry settings page, enters the final URL, and clicks **Save**. Because the host changes, the header values must be entered again, and any **Traces endpoint URL** needs the same new host or must be cleared. **Send test** checks the fix, and **Enable** resumes export within about a minute.